**Someone emails my agent a PDF. Can AgentMail get at the text inside?**

Yes. The AgentMail connector for Claude, which gives AI agents their own email inboxes, retrieves email attachments by ID and offers text extraction for PDF and DOCX files. The tool for attachments is `get_attachment`. A PDF that arrives in the agent's inbox can be retrieved by its ID, and its text can be extracted. PDF and DOCX are the two formats AgentMail's listing names for text extraction. Attachments are one of the six capability groups the connector exposes over MCP.